**Artifacts for sharing research themes from Claude Cowork**

An artifact gives a product team one link to the themes from an interview synthesis done in Claude Cowork. You ask Claude to publish it, for example:

```
Publish those themes as an artifact for the product team. Keep a "what shifted since last round" note at the top.
```

To refresh the artifact, re-run the synthesis skill or schedule it. This addresses the fact that a findings doc goes stale once the next round of interviews comes in.